# Decision guide: will your `ant` CLI agent workflow carry over to Amazon Bedrock?

Before you point `ant`, the official Claude Platform CLI, at Amazon Bedrock by setting `ANTHROPIC_BEDROCK_REGION` or `--bedrock-region`, compare your workflow with these cases.

**You manage agents and memory stores with `ant apply`.** This carries over. On Bedrock, `ant apply` works from the same files that you use elsewhere, and its requests go to the same place as the `beta:bedrock:*` commands, which by default is `https://bedrock.{region}.amazonaws.com/anthropic`.

**Your `ant apply` files include a skill, an environment, a vault or a deployment.** This doesn't carry over. Bedrock has none of those four, and `ant apply` stops when it reaches one.

**You attach to sessions from the terminal.** This carries over with a changed command name:

| Elsewhere | On Amazon Bedrock |
|---|---|
| `ant beta:sessions connect` | `ant beta:bedrock:sessions connect` |

**You run `ant beta:worker`.** This doesn't carry over, because the command is not supported on Bedrock.

**The same shell is configured for another way of reaching Claude.** Clean it up first, because Bedrock settings lose to the others. An `ANTHROPIC_API_KEY`, an auth token or a profile chosen with `--profile` wins over them, and so do settings for Google Cloud, Claude Platform on AWS and Microsoft Foundry. Run the following command to learn which credentials the CLI is using before you apply anything:

```sh
ant auth status
```